Any tool that splits text into numbered chunks for a language model such as Claude has a set of unique IDs available to it. How large those chunks should be, and how many IDs there should be, are questions that researchers have not settled. Most public tokenizers avoid both extremes and assign one token to each word or subword. The complete set of IDs that a tokenizer can emit is called its vocabulary.